**Glossary: terms on the Claude Mythos 5.1 specification sheet**

Claude Mythos 5.1 is offered only to organizations verified through Anthropic's verification programs. These entries explain the vocabulary used to describe it.

**Adaptive thinking.** A mode in which the Claude model itself decides how much to think, steered by the effort parameter. On Claude Mythos 5.1 it is always on.

**Context window.** For Claude Mythos 5.1, 1M tokens. See *tokenizer* for how much text that represents.

**Default effort.** The value that the effort parameter takes on the Claude API when a request doesn't choose one. Claude Mythos 5.1 defaults to `high`.

**Extended thinking.** The manual mode on earlier models, controlled with `budget_tokens`. It is a different mechanism from adaptive thinking.

**Input and output types.** Claude Mythos 5.1 reads text and images and writes text.

**Max output.** The limit on generated tokens in the synchronous Messages API, which is 128K for Claude Mythos 5.1.

**Reliable knowledge cutoff.** The date through which a model's knowledge is at its most extensive and reliable. For Claude Mythos 5.1 it is June 2026.

**Tokenizer.** The current one arrived with Claude Opus 4.7. With it, 1M tokens corresponds to roughly 555k words or 2.5M Unicode characters. Models that preceded Claude Opus 4.7 fit about 750k words into the same 1M tokens, so word estimates from those models run high.

**Training data cutoff.** Listed separately from the reliable knowledge cutoff, though for Claude Mythos 5.1 it falls in the same month, June 2026.